**Q: I've set up a few Claude plugins before and like to know the exact tool names up front. Which tools come with Brandfetch?**

Six tools appear on the Brandfetch plugin's page in the Claude marketplace:

- `brand_search`
- `build_logo_urls`
- `enrich_transaction`
- `get_asset_base64`
- `get_brand`
- `get_brand_context`

Three of the names begin with `get_`, and `get_brand` and `get_brand_context` are separate tools despite their similar names. The plugin that provides these six tools is described in its listing as pulling a brand's logos, colors, fonts, and voice into the conversation, backed by Brandfetch's index of 50M+ brands.